**After I sent a tool result, my capped Managed Agents session flipped to `running`. Does that mean it's calling the model past its budget?**

A `running` status alone doesn't mean that. In a budgeted Claude Managed Agents (beta) session with async tools, an idle event with `requires_action` can arrive before the one with `budget_reached`. Once you send your confirmation or tool result, the session can go `running` again without making any model request, and then go idle with `budget_reached`. Design your state handling to allow for the sequence of idle with `requires_action`, then `running`, then idle with `budget_reached`. Don't assume that the agent has resumed model work just because the status changed after your reply.